**Streaming logs from a legacy server in the MCP Inspector**

To see logs from a server connected under legacy MCP (before the 2026-07-28 revision), open the MCP Inspector's **Logs** tab, choose a level in **Set Active Level** and click **Set**. Later server logs then stream into the panel. One choice is enough because legacy logging is session-scoped: `notifications/message` at that level or higher keep coming for the rest of the session. It can be tried with the test server config `test-servers/configs/logging-legacy-http.json`. The underlying request is `logging/setLevel`.